Handing a candidate over to onboarding is the last key action in the hiring pipeline of Anthropic's HR plugin, and it belongs to the stage named Accepted, reached when the offer is accepted. Just before that, the compensation package and negotiation are the key actions while the offer is being extended, in the stage named Offer. Both are defined by the `recruiting-pipeline` skill in the human-resources plugin of the anthropics/knowledge-work-plugins GitHub repository.